`/v1/organizations/ip_allowlist` is the Claude Admin API path, in beta, for managing an organization's IP allowlist from its own systems. A `GET` on it reads the list, which supports audits, and a `POST` replaces the list. Typical changes include adding the address of a new office, which an enabled allowlist blocks until someone adds it, and removing ranges that are no longer used. The list behind this path is the same one shown on the settings page in the Claude Console or claude.ai.